A 401 partway through a Claude Platform Admin API session has a two-step recovery. First, rerun `export ANTHROPIC_AUTH_TOKEN=$(ant auth print-credentials --profile admin --access-token)`, which fetches a fresh token when the previous one has expired. Second, if that fails to help, sign in again with the identical `ant auth login` command, such as `ant auth login --profile admin --admin`, and rerun the export. With `ANTHROPIC_API_KEY` unset, the SDK and `ant` CLI in that shell keep sending the short-lived value in `ANTHROPIC_AUTH_TOKEN` regardless of the active profile, and that value isn't renewed automatically.